How long Claude Enterprise session data lasts depends on where it is retrieved from. Six years as the default, a finite custom conversation retention period where the organization sets one, or 30 days under HIPAA readiness: these are the Anthropic-held periods for Compliance API local sessions. Storage by Anthropic with no default period at all describes Compliance API remote sessions. If your own systems and rules decide the lifetime, the data came through OpenTelemetry logging for Cowork or Claude Code.